**Listing a plugin's contents before installation, with no session**

A reviewer who wants Claude Code's own view of a not-yet-installed plugin can get it from a local clone, and no Claude Code session starts in the process. The result names the plugin's agents, its skills and commands, its MCP and LSP servers, and each hook along with the event it is attached to, under the heading `Component inventory`. After cloning the repository containing the plugin, point this shell command at the plugin's directory:

```bash
claude --plugin-dir <plugin directory> plugin details <plugin name>
```